**Q: I've used Claude Code for a long time and have always left `~/.claude/todos/` alone, figuring my to-do lists live there. Is it still needed?**

No. `~/.claude/todos/` is a legacy directory that current Claude Code versions don't write to, and deleting it loses nothing. Three other directories have the same status:

- `~/.claude/statsig/`
- `~/.claude/logs/`
- `~/.claude/image-cache/`

All four can be removed with no loss. The directory to be careful with is the similarly themed `~/.claude/tasks/`: it holds your task lists, and deleting it loses them, including any that are still in use.